A bug fixed in one copy of an SDK's hand-written logic has to be fixed in the remaining copies within the same PR. Duplicates are common, because much of that logic is written several times, such as once per way of sending the same request. Moving it into a shared internal helper is considered better than keeping the copies aligned. Contributors to Anthropic's TypeScript SDK find this among the library design rules in the `CLAUDE.md` file of anthropic-sdk-typescript.